# What to keep on file for a Claude Enterprise MCP tunnel, and when it pays off

Replacing an MCP tunnel's certificate authority (CA) draws on a few records. Each entry below says what the record is for.

**CA expiry date.** Nothing in the tunnel stack renews the CA, and requests fail once the date passes. The date is your cutoff, unless you supplied a CA and its key. In that case the replacement must finish more than 90 days earlier.

**Preview status.** Open the tunnel's page in claude.ai. A **Beta** badge, a **Beta token** or a missing **Connect tokens** section marks a research preview tunnel, and "Upgrading from research preview" comes before any CA work on it.

**An Owner's name.** Every procedure needs someone with the Owner or Primary Owner role. That person reaches the tunnel through **Organization settings > Tunnels** (https://claude.ai/admin-settings/tunnels), reviews **Certificates** and creates tokens under **Setup tokens**.

**Chart version and digest.** `helm upgrade` needs both. If the digest is missing from your records, a recovered digest serves instead.

**Access details.** Note how to reach each install from a terminal that has OpenSSL 3.

**Old CA fingerprint.** Printing and recording it is the first step when replacing a CA that setup created. A replacement that gets interrupted continues with this recorded value. The record matters most when setup stops at the tunnel's limit of two certificates: the procedure is not started again. You make room, then pick up at the **Run setup** step with the old fingerprint from your file.